**`BetaMcp.mcpResourceToContent` won't compile in Java. I copied the name from our TypeScript code, so shouldn't it match?**

The names differ between Anthropic SDKs. In Java, the method that converts a Model Context Protocol (MCP) resource to Claude API content is `BetaMcp.mcpResourceContents(resource)`. The full set of Java client-side MCP helpers is:

| Java helper | Purpose |
| --- | --- |
| `BetaMcp.mcpTools(tools, mcpClient)` | Supplies tools to `client.beta().messages().toolRunner()` |
| `BetaMcp.mcpMessages(messages)` | Converts MCP prompt messages to Claude API message format |
| `BetaMcp.mcpResourceContents(resource)` | Converts a resource to message content |
| `BetaMcp.mcpResourceFiles(resource)` | Converts a resource for file upload |

All four come from the `anthropic-java-mcp` artifact, which needs Java 17 or later and is added alongside `anthropic-java`.